`content.fullTextList` is the field of a Glean `/rest/api/v1/getdocuments` response entry that holds the document's plain text. The text is in reading order and split into segments, which may be sections or chunks. Where the boundaries fall is backend-specific. The enterprise-search skill's API reference therefore says to concatenate the segments to obtain the full text.

```json
"content": {"fullTextList": ["...", "..."]}
```